# Which Claude Code settings files a cloud session can see

Claude Code settings are JSON keys that control things like the starting model, what runs without a prompt, and what an organization enforces. On your own machine, the terminal, the VS Code and JetBrains extensions, and the desktop app all read the same settings files. A cloud session works differently. It runs in a cloud environment, on another machine, against a fresh clone of your repository, so only some of those files are available to it.

The personal files are left behind. Your user settings in `~/.claude/settings.json` and your project local settings in `.claude/settings.local.json` both remain on your computer, and the cloud environment reads neither copy. The local file is not part of the clone.

The shared project file, `.claude/settings.json`, travels with the repository when it is committed. A cloud session reads it under one condition: the session began with a single repository, and no other repository has been added since. A key committed to that file takes effect in sessions that meet the condition. Some sessions load less of the file, and a project's cloud threads are one example.

Managed settings, the ones an organization deploys, split by how they are delivered. A `managed-settings.json` file or an MDM (mobile device management) profile installed on your device has no path to a cloud session. Server-managed settings from your organization do reach cloud sessions, although which cloud sessions receive them depends on the surfaces those settings cover.